**Seeing which official Claude Code plugins exist**

There are two ways to find out what Anthropic's official marketplace, its catalog of Claude Code plugins, contains. In a web browser, go to claude.com/marketplace/plugins, the plugins page of the Claude Marketplace website. From inside a Claude Code session, run this command and open the tab called **Discover**:

```
/plugin
```